**Self-test: banners, badges and tokens on a compromised Claude Enterprise MCP tunnel**

Each question assumes that an Owner (Owner or Primary Owner) is handling a compromised MCP tunnel together with the engineer who runs the tunnel stack.

**1. The tunnel's page has no Connect tokens section. Where does the response begin?**
It begins with the response for a research preview tunnel. A **Beta** badge or a **Beta token** sends you there too. Skip that detour if those steps already sent you to the compromise response.

**2. The page shows a Tunnel token. What does that indicate?**
The organization doesn't have access to MCP tunnels, and the **Tunnel token** appears in place of a banner or **Beta token**. If you can show its value, use the steps for "This is a beta tunnel." If rotating is all you can do, use the steps for a **Beta token**.

**3. The tunnel is archived. Are its tokens revoked?**
No. On the **Tunnels** page, set **Status** to **All**, open the archived tunnel, and revoke every token under **Setup tokens** and **Connect tokens**. Tell the engineer about any revoke that fails. A tunnel whose banner said "This is a beta tunnel" skips this step.

**4. A host could be exposed, and the page showed "Use connect tokens for this tunnel." What comes after archiving?**
Check each tunnel before continuing. A **Beta token** on the page has the same effect. If a tunnel that needs the check runs a release before 3.0.0, ask your Anthropic account team for the check, and revoke no certificate until then.

**5. Which other case requires that check?**
An Owner's account could also be compromised. Secure the account first, then check each tunnel.